**Coworker blocked from my shared artifact. Same org, signed in. Why?**

*Claude Team plan. Artifact came from a chat inside a project. Used "Share & copy link."*

The project is the likely cause. An artifact made in a chat and shared through "Share & copy link" is called a legacy artifact, and on Team and Enterprise plans it has an extra requirement when it was created in a project: each viewer also needs access to that project. Being signed in to your organization with a Team or Enterprise account is required, but for a project artifact it isn't sufficient. Check whether your coworker has access to the project where you made the artifact, because the link won't open for them without it.